A manufacturer labels Claude work with a tag key named `department`. The developer of its budget tracker wants one total per department covering claude.ai projects, standalone chats, and Claude Code and Cowork sessions, and he is unsure which parts of the grouping string to customize.

In the Usage and Cost Analytics API, the pattern is `tags.claude_apps[cost_code]`. Only the key in brackets changes; `claude_apps` stays exactly as written. With the Python SDK and `ANTHROPIC_API_KEY` set to an Analytics API key:

```python
client = anthropic.Anthropic()

rows = client.beta.organization.analytics.cost.list(
    starting_at="2026-12-01T00:00:00Z",
    ending_at="2027-01-01T00:00:00Z",
    group_by=["tags.claude_apps[department]"],
    limit=1000,
)
```

This grouping includes chat and session tags, the labels on work outside projects, so each department's December cost spans all of those places. Reports of this kind are in beta for eligible Claude Enterprise organizations.